A company selling a recipe-planning assistant has production, staging and experiments workspaces on Claude Platform. After turning on Enterprise Frontier Safeguards (EFS) for production, a developer assumes that any view of staging prompts by Anthropic staff would be logged too.

It wouldn't be. Access Transparency, the record of someone at Anthropic viewing an organization's data, turned on for production alone. The other workspaces get no records unless Access Transparency is on for the entire organization. Silence about staging therefore tells the developer nothing until that workspace is covered.

One variation matters to organizations that offer EFS to their own customers. Different Access Transparency rules apply in that case, but only in the organization that carries the customers' traffic. This holds on Claude Platform, Claude Models on Google Cloud (Anthropic managed) and Claude Platform on AWS.